The full-detail system prompt text for Claude Opus 5.6, which starts "Do not set yourself a word, page or item target", made legal work more complete in Anthropic's testing. The same text lengthened responses to legal and research tasks by 25–35 percent and made them 15–25 percent more expensive. For that reason, don't add it by default.